Eager to finish, a freelance developer named Oskar opens his chat app's settings and is about to save the address where events should be sent. His local server is still switched off, and he wonders whether he can start it afterward.

He should start it first. In the Slack × Claude Managed Agents quickstart (`managed-agents/slack` in anthropics/claude-quickstarts), setup order matters because Slack verifies the Request URL the moment it is saved. The server therefore has to be running before Oskar saves that URL. It starts with:

```bash
bun run dev
```

The quickstart also needs a public HTTPS tunnel such as ngrok, and its `src/slack-events.ts` file handles `url_verification`. If Oskar would rather not track the sequence himself, `claude "walk me through setting this up"` reads the project's `skill.md` and walks through the steps in the order that works.